Two routes exist for checking, on machines you control, the signed log that Anthropic keeps of your organization's Access Transparency events (the transparency log, in beta). Building your own verifier means working through the documented checklist with a tlog-tiles library, and that library must handle ECDSA note keys. The ready-made route is one Go binary whose code Anthropic has released as open source on GitHub under `anthropics/axt-verify`. Its command name is `axt-verify`.